Before planning a high-volume job around asynchronous, discounted processing, check which Claude interface the job is built on. If it consists of Messages API requests, those requests can be submitted together and their results retrieved once processing ends. If it is built on Managed Agents, this option does not exist. The feature with that boundary is batch processing, delivered through the Message Batches API at `/v1/messages/batches`.